To track down a bug, an agent in Claude Managed Agents might list the files matching a pattern, search for a function name, and then run a test command. The prebuilt `agent_toolset_20260401` has a tool for each step. Fast matching of files by glob pattern is `glob`. Text search with a regex pattern is `grep`. Executing a bash command within a shell session is `bash`.